A bookkeeper working solo usually answers clients within a few hours, yet she catches herself starting message after message with an apology for being slow. She wonders whether drafts written for her will carry the same habit.

Under the inbox-manager skill in Anthropic's Small Business plugin, Claude is told not to apologize for the delay unless the owner is genuinely late. The rule applies to every draft, and the reply-drafting reference gives the reason: "Reflexive apology in every reply trains customers to expect slowness."

The test is whether the owner is actually late. A client question that the bookkeeper is answering promptly gets a reply with no apology in it. If she really had let a message sit too long, the rule would allow the draft to apologize, since the lateness would then be real.